**Five slips to avoid when handling tokens in Claude Managed Agents with the PHP SDK**

These apply to the beta vault and session-resource calls. A vault stores MCP server credentials, and a `github_repository` resource is a repository mounted on a session.

**Writing array keys in camelCase.** The plain `auth` and `resources` arrays use snake_case keys: `mcp_server_url`, `refresh_token`, `mount_path`, `authorization_token`.

**Writing named arguments in snake_case.** Method arguments follow the opposite style: `vaultID`, `vaultIDs`, `sessionID`, `displayName`, `authorizationToken`. A repository token therefore has two spellings, depending on whether it is an array key at session creation or an argument in an update.

**Placing the OAuth client secret too high.** In an `mcp_oauth` credential it belongs in `token_endpoint_auth`, which is nested in the `refresh` block of `auth`:

```php
'token_endpoint_auth' => ['type' => 'client_secret_post', 'client_secret' => 'abc123...'],
```

**Dropping `type` when rotating a vault credential.** After an OAuth token refresh, the update supplies the new access token, expiry and refresh token, and it repeats the credential type:

```php
$client->beta->vaults->credentials->update(
    $credential->id,
    vaultID: $vault->id,
    auth: [
        'type' => 'mcp_oauth',
        'access_token' => 'xoxp-new-...',
        'expires_at' => '2026-05-15T00:00:00Z',
        'refresh' => ['refresh_token' => 'xoxe-1-new-...'],
    ],
);
```

**Putting the session ID first when replacing a repository token.** The token of a mounted repository can be changed on a session that already exists. The positional argument is the ID of the resource, and the session is given by name:

```php
$client->beta->sessions->resources->update(
    $repoResourceId,
    sessionID: $session->id,
    authorizationToken: 'ghp_your_new_github_token',
);
```

Both update calls share one layout: the ID of the item being changed leads, and the ID of the vault or session that contains it follows as a named argument.